The change request from a music-lesson scheduling app names one Anthropic account to exempt from the company's block on outside AWS identities. The platform engineer notices that a workspace also uses an encryption key the company keeps in AWS KMS, and asks whether one account ID covers both.

It doesn't. For customer-owned storage, part of Enterprise Frontier Safeguards (EFS, in beta) on Claude Platform, Anthropic assumes the bucket's IAM roles from AWS account `804820989669`. A workspace's customer-managed encryption key in AWS KMS is called from a different Anthropic account, `915198916910`.

Whether the second ID belongs in the request depends on the resource control policy (RCP). If its deny statement covers AWS KMS actions, as one with `"Action": ["sts:*", "s3:*", "kms:*"]` does, `915198916910` goes into the `aws:PrincipalAccount` exception alongside `804820989669`.